Server-side refusal fallbacks, the beta `Fallbacks` parameter in the Anthropic Go SDK, let a fallback model re-serve a Claude Fable 5.2 policy decline inside the same call. They are documented for two platforms only: the Claude API and Claude Models on Google Cloud (Anthropic managed). On any other platform, a Go application registers the client-side middleware from `lib/betafallback` with `option.WithMiddleware(betafallback.BetaRefusalFallbackMiddleware(...))`.